**Q: What exactly goes in the VPC Service Controls ingress rule so Claude Tag can query BigQuery?**

Add an ingress rule to the perimeter with three settings:

- **Identity:** the service account you created for Claude.
- **Source:** any source, meaning an access level of `*`.
- **Target:** the BigQuery API (`bigquery.googleapis.com`) on the project inside the perimeter.

To confirm it works, ask Claude to run the query that failed earlier; it now returns results. The rule has a cost. With it in place, the perimeter does not stop a leaked key for this service account, because a request authenticated with any of the account's valid keys passes the rule from any source.